Facing a failed ownership check before a deadline, a maintainer is tempted to regenerate the stored owner records so that the mismatch simply goes away.

The `owner-liveness-sweep` action in anthropics/claude-plugins-community does not allow that through its `refresh` mode. `refresh` is an additive-only update to the baseline file of owner logins and GitHub account ids. It adds live owners that are not yet baselined, prunes orphans (baseline owners whose entries have left the corpus), and never rewrites an existing recorded id. It also refuses to run while any `identity_changed` finding is present, that being the case where a login now resolves to a different account id than recorded. The maintainer has to resolve those findings first by reviewing the affected entries, and only then can `refresh` run.